**The `get_alerts` handler**

The `get_alerts` handler in the example Model Context Protocol (MCP) weather server, written with the TypeScript MCP SDK 2.0.0 or higher, uppercases the state code and requests active alerts from the National Weather Service API. If the request returns no data, it throws an `Error`. A state with no active alerts yields an empty list and is not an error.

```typescript
const stateCode = state.toUpperCase();
const alertsUrl = `${NWS_API_BASE}/alerts/active/area/${stateCode}`;
const alertsData = await makeNWSRequest<AlertsResponse>(alertsUrl);

if (!alertsData) {
  throw new Error(`Unable to fetch alerts for ${stateCode}.`);
}
```

`makeNWSRequest` is the server's fetch helper, which returns `null` on failure.